Two deployments of the same veterinary-clinic scheduler behave differently after an upgrade from Claude Fable 5.1 to Claude Fable 5.2. The scheduler has Claude operate a desktop booking program. The copy on Amazon Bedrock gets no tool error, while the copy on the Claude API answers each request with a 400 error.

The cause is the tool version. Both copies still declare the earlier `computer_20251124` tool. With the November 9, 2026 launch of Claude Fable 5.2 and Claude Mythos 5.2, that tool returned a 400 error on these models everywhere except Amazon Bedrock, which explains why only one deployment failed.

The fix given for this breaking change was to move to the computer use toolset. The team replaces `computer_20251124` with that toolset before running `claude-fable-5-2` or `claude-mythos-5-2` on any platform other than Amazon Bedrock.